**Q: How do I keep Claude Code at a 200K context window? I don't want the 1M one.**

Set `CLAUDE_CODE_DISABLE_1M_CONTEXT=1`, either in your shell or in a Claude Code settings file. In a shell, that looks like this:

```bash
export CLAUDE_CODE_DISABLE_1M_CONTEXT=1
```

Two things change. The `[1m]` model variants, through which Opus 4.6 and Sonnet 4.6 reach 1 million tokens, disappear from the model picker. Claude Code also treats the models that normally default to 1M (Fable models, Sonnet 5 and later, Haiku 5.5, and Opus 4.7 and later) as having a 200K window. At 200K, those sessions compact if auto-compaction is on, or stop with the context-limit error if it's off.